`BetaRunnableTool.of` is the factory method that creates a tool for the beta tool runner in the Claude API's Java SDK. It lives on `com.anthropic.helpers.BetaRunnableTool` and takes two arguments: an input class that describes the tool's parameters, and a lambda that runs when Claude calls the tool. The lambda's argument is an instance of the input class, so parameters are read from its public fields. In this example, `GetWeather` is the input class and `weatherService` is an application object.

```java
static class GetWeather {
    public String location;
    public String unit;
}

BetaRunnableTool getWeather = BetaRunnableTool.of(
    GetWeather.class,
    input -> BetaToolResultBlockParam.Content.ofString(
        weatherService.currentWeather(input.location, input.unit)));
```